`tools`, the list passed to `client.beta.messages.tool_runner(...)` in Python or `client.beta.messages.toolRunner({...})` in TypeScript, accepts a browser driver instance as an entry. The driver is the object that operates the browser for Anthropic's beta browser toolset. In the Python call below, `browser` holds that instance:

```python
runner = client.beta.messages.tool_runner(
    model="claude-opus-5-6",
    max_tokens=1024,
    tools=[browser],
    messages=[{"role": "user", "content": "Open example.com and tell me its heading."}],
)
```

TypeScript writes the same entry as `tools: [browser]`.